The debugger panel of a choir rehearsal scheduling tool draws an arrow for every tool call and every outgoing message between agents. Its developer knows that the agent sought guidance from a stronger model, yet no arrow points to it.

The panel listens for the wrong events. The stronger model is a Claude Managed Agents (beta) advisor, which the session's primary thread consults mid-turn. A consultation emits no `agent.tool_use` and no `agent.thread_message_sent`, so neither listener fires.

What the client does see is the lifecycle of a thread named `anthropic.advisor`, plus one delivery. The consultation opens with `session.thread_created` and `session.thread_status_running`, both carrying that name in `agent_name`. The advice arrives as `agent.thread_message_received` with the name in `from_agent_name`.

To fix the panel, the developer draws the outgoing arrow on `session.thread_created` for that name and the returning arrow on the delivery event.